**How to plan firewall egress for an MCP tunnel on Claude Platform**

These steps apply to MCP tunnels on Claude Platform, a research preview feature for reaching MCP servers in a private network. Two containers run on your side: cloudflared and Anthropic's proxy, which routes requests to your MCP servers.

1. **Identify the container that dials out.** cloudflared is Cloudflare's open-source tunnel connector, and it initiates the connections from your network. It is a transport component and is unrelated to a Managed Agent.

2. **Allow egress to the tunnel edge.** The tunnel edge is the group of Cloudflare edge servers that cloudflared connects to:

| Setting | Value |
| --- | --- |
| IPv4 range | `198.41.192.0/19` |
| IPv6 range | `2606:4700:a0::/44` |
| Port | 7844 |
| Protocols | TCP and UDP |

3. **Leave inbound rules alone.** The firewall sees only egress on port 7844, and the tunnel opens no inbound port. MCP requests do travel from Anthropic toward your network, but they ride over the connection that cloudflared already established. "Outbound-only" describes who opens the connection, and it says nothing about which way requests flow.

4. **Account for the local hop.** cloudflared moves encrypted traffic between the edge and the proxy, and it passes each request to the proxy on `localhost:8080`.

5. **Record who operates what.** The address ranges are those of Cloudflare edge servers, and Cloudflare operates the underlying network. The tunnel running over those servers is provisioned and controlled by Anthropic, which is why you may hear it called the Anthropic-operated tunnel edge.